Each time a design agency opens a workspace for a new client, Rafael has to remember to let the shared automation pipeline get Anthropic tokens there. He keeps a checklist for it and sometimes misses a step.

The pipeline's federation rule, which mints access tokens for its external OIDC identity, can cover this. With an `org:admin` OAuth token, he calls the Claude API's Update Federation Rule endpoint, `POST /v1/organizations/federation_rules/{federation_rule_id}`, with this body:

```json
{"applies_to_all_workspaces": true}
```

True enables the rule for every workspace in the organization, including workspaces created later. The target service account must still be a member of the workspace a token is scoped to, and it is implicitly a member of the default workspace.

Setting `false` later is rejected with 400 if no workspace would remain enabled. A rule with only a legacy `workspace_id` binding continues to mint.